# Worked example: scoring one sweep cell with `run_cell`

The eval-audit-and-sweep skill comes from Anthropic's "Picking the Right Model" workshop at the Code with Claude conference (repository anthropics/cwc-workshops). Its `sweep.md` reference shows how to measure a *cell*, meaning one combination of model, thinking setting and effort level. The example wrapper is meant to be adapted to the user's framework, not copied verbatim:

```python
import time

def run_cell(model, thinking, effort, examples, run_one, judge, price):
    passes, in_tok, out_tok, secs = 0, 0, 0, 0.0
    lats = []
    for ex in examples:
        t0 = time.monotonic()
        pred, usage = run_one(ex, model=model, thinking=thinking, effort=effort)
        dt = time.monotonic() - t0
        secs += dt; lats.append(dt)
        in_tok += usage.input_tokens
        out_tok += usage.output_tokens
        passes += judge(pred, ex.expected)
    cost = in_tok / 1e6 * price[0] + out_tok / 1e6 * price[1]
    n = len(examples)
    return {
        "pass_rate": passes / n,
        "cost_per_task": cost / n,
        "cost_per_success": cost / passes if passes else float("inf"),
        "secs_per_success": secs / passes if passes else float("inf"),
        "p50_latency": sorted(lats)[n // 2],
    }
```

Each example is timed with `time.monotonic()`, its tokens are added to running totals, and the judge's verdict is counted.

Take a hypothetical cell with 20 examples, 15 passes, a computed cost of $3.00 and 300 seconds in total. The five metrics come out as follows:

- `pass_rate` is 15 / 20 = 0.75.
- `cost_per_task` is $3.00 / 20 = $0.15.
- `cost_per_success` is $3.00 / 15 = $0.20.
- `secs_per_success` is 300 / 15 = 20.
- `p50_latency` is `sorted(lats)[10]`.

Had nothing passed, both per-success values would be `float("inf")`.

The sample size limits how finely this result can be read. At n=20, one task is worth 5 percentage points of pass rate, so the skill treats smaller differences as usually not meaningful and requires this noise floor to be stated beside the headline.